**`e.viewport` in a Claude Code `ui.render` hook**

`e.viewport` is a field on the event a Claude Code mod's `ui.render` hook receives. It holds three values: `columns`, `rows` and `isFullscreen`. In the terminal and the Desktop app, the field is absent until the app has measured its window, so the hook can run without it. In those two apps, `rows` gives the height of the entire window.